**Removed a user from a workspace, but an old key still works. Why?**

*I took someone out of a Claude Platform workspace and one of our older Claude API keys is still accepted. Should I expect their Claude Code key to linger too?*

The outcome depends on the key type. If that older key is a workspace key, meaning a legacy key without an owner, this is expected: workspace keys continue to work when a user is removed from the workspace.

Keys in the Claude Code workspace, which Anthropic creates automatically to hold Claude Code traffic, behave the opposite way. Each one is bound to the member who created it and stops working when that member is removed from the Claude Code workspace or from the organization.